Residents report potholes and broken streetlights through a town council app, and a Go function has Claude boil the reports down for the road crew. The developer wraps the function in a timed step, then hesitates over two context variables: the one that came into the function and the one that starting the step handed back.

The returned one goes to Claude. In OpenTelemetry for Go, `Start` yields a new `ctx` along with the span, the record of the application's step. Passing that `ctx` to the Anthropic Go SDK call makes the SDK span nest under the application's span:

```go
ctx, span := otel.Tracer("my-service").Start(ctx, "summarize_issues")
defer span.End()
message, err := client.Messages.New(ctx, params)
```

`defer span.End()` closes the application's span when the function returns. A tracer provider has to be registered before this call is made, for example with `otel.SetTracerProvider(provider)`.